**Crossbeam in the Claude marketplace: an introduction**

Among the plugins offered in the Claude marketplace on claude.com is Crossbeam, presented under the line "Explore partner data and ecosystem insights in Claude." The plugin links a Claude workspace to Crossbeam, and its stated purpose is to "bring Ecosystem Intelligence into every AI workflow." Ecosystem Intelligence is the name the listing gives to what Crossbeam supplies once that link is made.

The component that does the connecting is called the Crossbeam MCP Server. According to the listing, this server gives Claude secure access to the user's partner data and account data. Three kinds of information are named as things it surfaces: overlaps, partner activity and warm paths. All three appear directly in chat.

The listing then moves from what the server shows to what a person can do with it, and it names three uses. The first is enriching AI responses with real-time ecosystem context. The second is prioritization, which the listing says the server makes smarter. The third is uncovering co-sell opportunities. The listing closes that sentence with the words "without leaving your conversation," which matches its earlier statement that results are surfaced in chat.

These descriptions are the listing's own claims about the plugin. Taken in order, they describe a connection between a Claude workspace and Crossbeam, secure access to two kinds of data, three kinds of surfaced information and three intended uses.